# One inquiry over time: EH-RFQ-0912

This timeline follows an example inquiry from Example Hydraulics through Chain 1 (RFQ to quote) of Anthropic's claude-for-manufacturing plugin, under version 7 of the intake form contract. The course of events is illustrative; the rules are the contract's.

**Intake.** The `customer-inquiry-intake` skill drafts three questions for the customer. It still produces a `recommendation`, scored on what is known, because open questions never justify withholding one. The form carries `recommendation_provisional: true`, and `would_change_recommendation` names the particular answers that would shift the result. Had the field been null, that would have meant the skill could not score at all, not that it was waiting.

**Pause.** The chain waits days for a customer, so the form itself serves as the state. It is saved on the private Open work page as `inquiries/example-hydraulics-EH-RFQ-0912.intake.txt`, following the pattern `inquiries/<customer-slug>-<rfq_reference>.intake.txt`. The workspace and the export folder are never used for it. The inquiry's line on the page reads `paused_at_step: 5`, `waiting_on: customer answers to Q1-Q3` and `stale_after: 2026-11-17`.

**Silence.** No reply comes and the inquiry goes stale. For decision purposes it remains `open`, and `bid_decision_state`, the field recording whether a human has ruled, stays at `draft`.

**Reply.** The answers arrive in a new session. That session brings in the Open work page, reads the line for EH-RFQ-0912 and opens the form from the page's copy. Because the saved `open_questions` text is verbatim and numbered as sent, each answer is matched to Q1, Q2 or Q3 without guessing. Work picks up at step 5, the value of `paused_at_step`, and the inquiry is not started over.